The Slop Test, a reference file of the outreach-composer skill in Anthropic's small-business plugin, includes a worked rewrite with made-up people and companies. A cold email that fails every check is reduced to less than half its length. The opener becomes a real fact, the credentials become a specific claim about comparable customers, and the ask becomes answerable. Every banned phrase is removed, and the result uses the owner's own greeting, sign-off, characteristic phrase and sentence length.